A finance associate at a payments company sees that the ledger lists ether on two networks for one wallet, while the outside data shows just one ether line. There is nothing to pair the second balance with.

The tres-asset-balance-validation skill in the TRES Finance plugin for Claude Code, which checks TRES Finance balances against DeBank, covers this as a rare fallback. Normally it matches native tokens chain by chain. It aggregates TRES balances across chains only when DeBank returns fewer entries than TRES for the same symbol, which can happen if DeBank merges certain bridged token balances. Whenever it aggregates, it adds a note such as:

```
"Aggregated: ETH (eth) + ETH (arb)"
```

The note tells the associate that the row sums more than one chain's balance rather than reflecting a single chain.